The `/usage` command in Claude Code can be reached under a second name. Someone who remembers the word "cost" and not "usage" can type that word after the slash and get the same command, because Claude Code defines `/cost` as an alias for `/usage`. The two lines below therefore do the same thing inside a session.

```
/usage
/cost
```